**Q: So Outtake's Recon Agent is basically a takedown bot for fake login pages?**

No, its job is wider. Anthropic's July 2026 article says the Recon Agent, Outtake's autonomous cyber investigator built on Claude, investigates the full network behind an impersonation instead of just taking down a cloned login page. It first gathers and classifies evidence from the impersonation event. It then follows those leads to connected infrastructure, like a fake Telegram account that presents itself as "Customer Support," and maps the adversarial network in a graph. Its final step produces a report explaining the investigation process, a profile of the threat actor, and a reconstructed timeline of what the attacker did.